**My understanding is that alternative approaches in a Claude cookbook go under "Variations" and tuning advice under "Performance Notes". Have I got that right?**

Yes. In the cookbook-audit skill, the review rubric in Anthropic's claude-cookbooks repository, Variations is the optional section for alternative approaches or extensions, and Performance Notes is the optional section for optimization considerations. A third optional section, Further Reading, holds links to relevant docs, papers or deeper explanations. Further Reading fits the skill's position that cookbooks are not reference docs: they do not document every parameter exhaustively and instead link to appropriate resources in the documentation as needed.